**Adspirer Search Ads: an overview**

Adspirer Search Ads is a plugin for Claude, made by Adspirer. It runs search campaigns on two advertising platforms, Google Ads and Microsoft Advertising (Bing Ads), from within Claude. The work passes through Adspirer's hosted Search Ads MCP server, where MCP stands for Model Context Protocol.

In the Claude marketplace, the plugin appears under three categories: Marketing, APIs and Websites. Its developer tier is "Verified", the label for plugins from developers whose identity Anthropic has verified.

The capabilities that the marketplace listing describes fall into three groups. The first is research and diagnosis. According to the listing, the plugin can research Google keywords with live CPC (cost per click) and search volume, review search terms and add negative keywords, find wasted spend, and check impression share and Quality Score.

The second group is campaign management. The listing says that the plugin manages bids, budgets and responsive search ad copy, and it names three campaign types for this work: Search, Shopping and Performance Max.

The third group is reading from other Google tools, and it carries a condition. Adspirer Search Ads can read Google Analytics 4, Search Console and Tag Manager when the user connects them. The listing describes this access as reading, whereas it describes bids, budgets and ad copy as things the plugin manages.